Nothing has happened for several minutes in a bakery chain's flour-ordering session. There is no error and no order, and the last event the developer finds is `session.status_idle` with `stop_reason.type: requires_action`.

In Claude Managed Agents (beta), that combination means the session is waiting on the user, for example because a tool call is paused for approval. The `ant` CLI can answer such a call by attaching a terminal to the session:

```sh
ant beta:sessions connect sesn_011CZkZAtmR3yMPDzynEDxu7
```

The command loads the transcript and follows it live. When a call awaits approval, the input line becomes **Allow tool call?** with **Yes**, **No** and **No, and tell the agent why**, and the CLI sends `user.tool_confirmation`, with any typed reason as `deny_message`. Ctrl+C detaches while the session keeps running. The terminal view needs an interactive terminal; adding `--web` opens the Console session viewer instead.